**Q: My store has hundreds of entries for one session, yet `getSessionMessages` hands back a tiny list. Where did the rest go?**

Nothing was lost. In the TypeScript Claude Agent SDK, `getSessionMessages({ sessionStore })` returns the linked message chain that the agent would see if it resumed the session. Auto-compaction replaces earlier turns with a summary, so the chain after compaction can be far shorter than the stored data: a session with 503 raw entries in the store may come back as 18 messages.

For the complete raw history, including the turns from before compaction and the metadata entries, bypass that function and call your adapter's `load` method yourself. Here `store` is your `SessionStore` and `key` is a `SessionKey` with `projectKey` and `sessionId`:

```typescript
const entries = await store.load(key);
```